Point and bounding-box coordinates can become silently incorrect after a move to Claude Haiku 5.5 if the rescaling code keeps the wrong image limits. Claude Haiku 4.5 and earlier Haiku models downscale above 1,568 pixels on the long edge or 1,568 visual tokens, whereas Claude Haiku 5.5 does so above 2,576 pixels or 4,784 visual tokens. Nothing errors on a mismatch, so the rescaling logic must be updated to Claude Haiku 5.5's long-edge and visual-token limits.